"It says installed, but where do I type?" A biology graduate student has added Claude to VS Code to get help with her analysis scripts and is staring at a window with nothing open in the editor.

In the Claude Code extension for VS Code, conversations happen in the chat panel. With her project open in VS Code, she opens any file and looks at the top right of the editor for the Claude icon, which is drawn as an orange starburst. Clicking it opens the panel. If a sign-in screen appears, she signs in first and finishes in her browser. The prompt box, the field where messages are written, sits at the bottom of the chat panel. She types her question about the script there and presses `Enter` to send it.